**Q: I've built real-time apps before, but not on Zoom. How should I model participants and streams in a Video SDK Linux app?**

The partner-built Zoom plugin in Anthropic's knowledge-work-plugins repository covers this in step 4 of its Video SDK Linux preflight runbook, "Confirm Event/State Handling." It gives three rules.

First, keep participant state keyed by user/session IDs. Second, reconcile subscribe and unsubscribe transitions for each stream type it names: video, audio and share. Third, treat reconnect events and device-change events as first-class state transitions, so that your state model handles them directly as it does other session changes.

These rules fit the runbook's earlier check that UI and state in a Video SDK app are driven by session events, not meeting semantics.